**Keeping a proxy and custom timeouts working in Anthropic Python SDK v1**

At a manufacturing company, Yuki's reporting job reaches the Claude API through an office proxy with a short connection timeout. She built those settings from the `httpx` package under SDK `0.x`, and she is about to rewrite them by hand for v1.

One line is enough. In v1 of the Anthropic Python SDK, any custom HTTP client, transport, timeout or limits object passed to the client must come from `httpx2`, the API-compatible fork of `httpx`. The simplest edit aliases the import, leaving the rest untouched:

```python
import httpx2 as httpx
from anthropic import Anthropic, DefaultHttpxClient

client = Anthropic(
    timeout=httpx.Timeout(60.0, connect=5.0),
    http_client=DefaultHttpxClient(
        proxy="http://my.proxy.example",
        transport=httpx.HTTPTransport(local_address="0.0.0.0"),
    ),
)
```

Yuki could also write `import httpx2` and rename each reference. `DefaultHttpxClient` needs no edit, since the SDK's re-export already points at `httpx2`.